**Fetching information from an MCP server**

Some client needs involve retrieving information and no action at all. A developer building an ordinary HTTP server would answer such a need with a GET request handler. When the server speaks the Model Context Protocol (MCP), the comparable feature is called a resource. Defining one makes data on the server available to connected clients, so it is the choice whenever the job is to get information and not to carry out an operation.